Priya runs the developer platform at a logistics firm and has fixed her team's Claude Code deployment to one Opus version on Amazon Bedrock. She wants to predict how much context each session will get before rollout.

In Claude Code, the context window for a pinned model ID depends on which model Claude Code matches that ID to. A match can happen in two example ways. The ID can contain the model's Anthropic API ID, as `us.anthropic.claude-opus-4-8` contains `claude-opus-4-8`. Or an entry in the `modelOverrides` setting, which maps Anthropic model IDs to provider-specific strings, can map the model to the ID:

```json
{
  "modelOverrides": {
    "claude-opus-4-7": "arn:aws:bedrock:us-east-2:123456789012:application-inference-profile/opus-prod"
  }
}
```

With this entry in the settings file, Claude Code matches the inference profile ARN to Opus 4.7. Priya's first step is therefore to check which model each pinned ID matches, since the default window follows from that model.